**How to send an image to Claude through the Claude API in Python**

Claude's vision capabilities allow a Claude API message to carry images as well as text. Once an image is in the message, you can ask Claude to describe it, compare it with other images, count the objects in it, or carry out a complex visual analysis.

**Step 1: Choose how to supply the image.** The API accepts either base64-encoded data or a URL to the image. Base64 is an encoding that turns binary data into text, and it is the method used below.

**Step 2: Encode the file.** Open it in binary mode (`"rb"`), encode the bytes, and decode the result into a string.

```python
import base64

with open("image.png", "rb") as f:
    image_bytes = base64.standard_b64encode(f.read()).decode("utf-8")
```

**Step 3: Build the user message.** A message holds blocks, each with a `type`. Place an image block next to a text block that contains your question. Here `add_user_message` stands for a helper in your own code that adds a user message to `messages`.

```python
add_user_message(messages, [
    {
        "type": "image",
        "source": {
            "type": "base64",
            "media_type": "image/png",
            "data": image_bytes,
        }
    },
    {
        "type": "text",
        "text": "What do you see in this image?"
    }
])
```

**Step 4: Send the request and read the reply.** Nothing about the conversation changes compared with a text-only one. Your server sends the user message with its image and text blocks, and Claude answers with a text block that holds its analysis.